**The `budget` object on a deployment**

A Claude Managed Agents deployment, which starts sessions, takes a `budget` object identical in shape to the one a session takes. You can supply it when creating the deployment or when updating it. The feature is in beta.

```json
{
  "budget": {
    "type": "limit",
    "max_list_cost": { "amount": "2000", "currency": "USD" }
  }
}
```

The `amount` string is counted in US cents, so `"2000"` here sets a cap of $20. The `type` is always `"limit"`.